Getting from a reported error to its root cause and a proposed fix is the benefit that the claude-automation-recommender skill attaches to one of the MCP (Model Context Protocol) servers it recommends. According to the skill's `mcp-servers.md`, in the claude-code-setup plugin of anthropics/claude-plugins-official, connecting this server lets Claude look into issues in Sentry, identify what caused them and suggest how to fix them. The server in question is Sentry MCP.